Only a date and two headers are needed to read an organization's Claude Code metrics from a terminal with cURL:

```bash
curl "https://api.anthropic.com/v1/organizations/usage_report/claude_code?starting_at=2025-09-08" -H "anthropic-version: 2026-10-21" -H "x-api-key: $ANTHROPIC_ADMIN_KEY"
```

The query string selects the day, one header sets the API version to `2026-10-21`, and the other passes the Admin API key kept in `ANTHROPIC_ADMIN_KEY`. Neither `limit` nor `page` appears, as both are optional. This command is the minimal form of a call to the Claude Code Analytics API.